"One of the few approaches that consistently works" is Owen Henkel's description of teaching students at their current level while giving them practice opportunities and immediate feedback. The Rising Academies Product Manager said robust evidence shows the method is highly effective. In practice, it means that what a student can actually do, and not the grade the student is nominally in, sets the level of the learning. Rising Academies applies this principle in Rori, the math tutor it developed with Claude.